**Q: I'm adding a plugin to claude-for-legal and noticed the plugin list in `marketplace.json` isn't alphabetical. Should I sort it while I'm in there?**

Ask first. The rule you've run into is invariant I1, one of the marketplace invariants I1–I11 that `claude-plugins-official` adds on top of the schema check and that apply to anthropics/claude-for-legal as well. I1 says the `plugins[]` array should be alpha-sorted by name, ignoring case. The claude-for-legal CLAUDE.md describes this as currently a known warning, because the array in `.claude-plugin/marketplace.json` is arranged in a curated display order. Its instruction to anyone adding a plugin is to ask before re-sorting the whole array.